For most of a domain or ID correction, an Argo CD deployment of a Claude Enterprise MCP tunnel runs with two temporary changes. Automated sync is off, since it would deploy every edit immediately, and one setting is held at `false` after its original value has been written down. Both are reverted at the very end, after the revocation and Secret deletion steps: automated sync is re-enabled, and the recorded value goes back into `setup.skip`.